**This is driving me nuts. Our Claude Team plan shows seats available, but "Add member" won't work. What am I missing?**

Look at your pending invitations. On a Team plan, an invitation that hasn't been accepted yet still counts toward the organization's seat limit, so outstanding invites can use up room even while seats show as available. There are two ways out: revoke the pending invitations that you don't expect anyone to accept, or purchase additional seats, which an Owner or Primary Owner can do. Members set to "No seat assigned" aren't the cause, since they don't count toward the limit.